The `^` anchor at the start of a Claude Tag path pattern forces the match to begin at the first character of the request path. Path patterns are the RE2 regular expressions in a Bundle domain entry's `match.path_patterns` list, and an unanchored one can match anywhere in the path.

| Pattern | Result |
| --- | --- |
| `^/docs/` | Covers paths under `/docs/` and leaves out `/docs` itself |
| `/docs` | Covers `/docs`, `/docs-old` and `/private/docs/plan` |

Domain entries are a Bundle's allow and block rules, managed through the beta Claude Tag API, which only Claude Enterprise organizations can use.